`"pause_turn"` is a `stop_reason` value in Claude Messages API responses. It means the API paused a long-running turn. To continue, the caller sends the response back as-is in another request, without modifying it. This differs from `"end_turn"`, which reports that the model reached a natural stopping point.

```json
{
  "role": "assistant",
  "stop_reason": "pause_turn"
}
```